Lena is cleaning up a research lab's Python agent. She needs to tell Claude's prose apart from its function requests, and she keeps guessing at which module holds each class.

The Anthropic Python SDK splits these types across two modules. `TextBlock` and `ToolUseBlock` are in `anthropic.types`. The beta types `BetaTextBlock`, `BetaToolUseBlock` and `BetaMessageParam` are in `anthropic.types.beta`:

```python
from anthropic.types import TextBlock, ToolUseBlock
from anthropic.types.beta import BetaMessageParam as MessageParam
from anthropic.types.beta import BetaTextBlock, BetaToolUseBlock

messages: list[MessageParam] = []
```

The Claude Cookbook's traditional tool calling loop, which sends its requests through `client.beta.messages.create`, tests each content block against both the beta and non-beta variants. A text block holds Claude's written words and is matched with `isinstance(block, (BetaTextBlock, TextBlock))`. A tool use block holds a request to run a tool and is matched with `isinstance(block, (BetaToolUseBlock, ToolUseBlock))`.